**Three ways to give the auto mode classifier context**

`autoMode.environment`, `autoMode.allow` and a direct instruction to Claude are the three fixes for a policy denial in Claude Code auto mode, where a classifier screens tool calls. All three give the classifier more context about a call you meant Claude to make. An explicit instruction covers a single call. An `autoMode.environment` entry covers a destination you trust. An `autoMode.allow` entry covers a routine action you want permitted from now on.